Before porting web search or web fetch code from a Messages API loop, search it for settings that will not survive the move to Claude Managed Agents (beta). The names to look for depend on the SDK language. A C# or Go codebase writes them `MaxUses`, `Citations` and `CacheControl`. Java and PHP code uses `maxUses` and `cacheControl` for two of them. In their base spelling, the unavailable fields are `max_uses`, `citations` and `cache_control`.